**Q: I've never written a press release. What shape does Anthropic's marketing plugin give one?**

According to the plugin's `content-creation` skill, a press release opens with a factual, newsworthy headline under 80 characters. A subheadline that adds context is optional. The dateline gives the city, state and date, and the lead paragraph covers who, what, when, where and why in 2-3 sentences.

Body paragraphs then supply supporting details, quotes and context. Two items finish the release: the boilerplate, which is a standardized description of the company, and a media contact with name, email and phone.